**Q: I opened a pull request, and the Claude check has said "Code review queued..." for a bit. Is it stuck? Where do I even start looking when Code Review seems off?**

Start with the check run named **Claude Code Review** on the pull request. A check run is the status entry GitHub lists for a pull request, and the title of this one tells you how far Claude's review got. **Code review queued...** and **Code review in progress...** both mean the review is either waiting to start or already running. Neither title asks anything of you except patience: wait until the title changes. The new title will tell you the outcome, for example that no issues were found, that issues were found, or that the review failed or was skipped.